Case count (n) and rep count (R, the repeated runs per case) act as two knobs on one dial in an eval. That dial is the noise floor, the half-width of the paired-difference 95% confidence interval, which is computed at n × R. For a pass-rate it is roughly `1/sqrt(n·R)`. When sizing the case set for a Claude API eval, budget both numbers in the same decision and do not leave reps for later.